Halfway through building a glaze-chemistry advisor for pottery studios, a Python developer wants the API to boil down early messages while Claude's reasoning in the latest exchange stays usable. She has picked Claude Fable 5.1 on the Claude API and needs to know how to switch this on.

The feature is compaction and preserved thinking. It is still in beta, covers select Claude models only, and requires the beta header `compact-2026-09-04`. The Python SDK takes the header in `betas`:

```python
import anthropic

client = anthropic.Anthropic()

summary = client.beta.messages.create(
    model="claude-fable-5-1",
    max_tokens=16000,
    system=SYSTEM,
    betas=["compact-2026-09-04"],
    thinking={"type": "adaptive"},
    messages=history[:2],
    compaction={"type": "summarize"},
)
```

Here `SYSTEM` is the app's system prompt and `history` is its message list. Messages left out of the request are the kept turns, which she sends unchanged after the summary. Setting `prefix_mismatch_behavior` needs a second header, `thinking-binding-controls-2026-08-01`.